`seccomp` is a Linux-only option of Anthropic Sandbox Runtime (srt) with the fields `applyPath` and `argv0`. `applyPath` points at an `apply-seccomp` binary to use instead of the packaged one, and the packaged binary is still used when nothing exists at that path. `argv0` invokes the binary as a multicall binary, meaning one that dispatches on the `ARGV0` environment variable. Once `argv0` is set, `applyPath` is used verbatim with no existence check, and it must resolve inside the bubblewrap namespace.